**Q: I figured the Executive Summary in the Claude for Financial Advisors pre-meeting prep doc would tell me whether the portfolio still fits the client, and that the chat reply has its own shorter recap. Do I have that right?**

Neither part holds. The pre-meeting skill defines the Executive Summary as two or three sentences for the advisor to read before walking in, covering where the household stands and what the meeting is likely to turn on. It makes no call on whether the portfolio suits the household. As for the chat, Claude's reply opens with that same summary, and the skill rules out writing a second version for chat.